# Briefing: the closing stages and deliverable of the system-design skill

**Subject.** This briefing covers `system-design`, a skill in Anthropic's Engineering plugin, published in the GitHub repository `anthropics/knowledge-work-plugins`. The skill gives Claude a five-step framework for designing systems. The last two steps and the instructions on output are the parts described here.

**Step 4, Scale and Reliability.** Four topics make up this step. Two relate to scale: load estimation, and the choice between horizontal and vertical scaling. The remaining two are failover and redundancy, and monitoring and alerting.

**Step 5, Trade-off Analysis.** The skill's position is that no decision comes without trade-offs, and it directs that they be made explicit. It names five things to consider: complexity, cost, team familiarity, time to market and maintainability. A step 4 choice such as horizontal versus vertical scaling is itself a decision, so under this rule its trade-offs are to be stated openly as well.

**The deliverable.** Claude is told to write design documents that are clear and structured. Three elements are specified. The first is diagrams, either drawn in ASCII or described. The second is explicit assumptions. The third is trade-off analysis, which means that the fifth step appears in the document itself.

**A standing instruction.** The output guidance ends with this sentence: "Always identify what you'd revisit as the system grows." A reviewer comparing a design document with the skill's instructions can check for four things: the diagrams, the stated assumptions, the trade-off analysis and a statement of what to revisit with growth.